Growers in a farm cooperative send harvest reports to a yield-planning app. Plain questions work, but each request that points Claude at an uploaded file comes back as `400 Bad Request`, and the developer has added a retry loop.

The app's deployment on Claude in Microsoft Foundry is hosted on Azure, where this error is returned by design. Azure-hosted deployments reject requests that use the Files API, code execution, Agent Skills, programmatic tool calling, or web search and web fetch versions later than `web_search_20250305` and `web_fetch_20250910`.

Foundry deployments hosted on Anthropic support all of these. The fix is to create a Hosted on Anthropic deployment of the model, pass its name in `model`, and delete the old deployment once traffic has moved. Within the same Foundry resource, the endpoint URL and authentication stay unchanged.